"fiscal" is a component included in the Fiscal.ai plugin for Claude. It uses the production Fiscal.ai MCP to obtain source-linked data and research on public companies. The plugin's marketplace listing names several of the areas that it covers: company discovery, filings, financial statements, segments and KPIs (key performance indicators), prices, capitalization and ratios. These are examples of its coverage rather than a complete list.